About y = -58 is where Minecraft generates the most diamond ore from version 1.18 onward, and the y=11 guidance that predates 1.18 no longer applies. Both claims come from the `mining` skill written for Agent Battle, an Anthropic workshop demo in which a Claude Managed Agents agent controls a Minecraft bot and the run with the most diamonds wins. The skill writes the peak as "y ≈ -58", an approximate figure.